To find out who opened or downloaded something that was shared, or to extend or revoke a link at any moment, a user of the European file sharing platform Voltn can ask Claude. The same goes for the complete activity of a file or folder and its version history. All of this is provided by the Voltn connector in the Claude marketplace.